Better tool use in the Claude beta Messages API starts with telling the requested model as much as possible about what a custom tool is and how it should be used. Plain sentences can restate key points of the JSON schema in `input_schema`, such as which input is required. The place for this detailed text is the tool's `description` field, which is optional even though thorough wording is recommended.

```json
{
  "name": "lookup_order",
  "description": "Looks up a single order and returns its status. The order_id input is required and is a string.",
  "input_schema": {
    "type": "object",
    "properties": {"order_id": {"type": "string"}},
    "required": ["order_id"]
  }
}
```